**Do I need a cleanup job for Sealed Safety Data in Amazon S3?**

*I'm setting up an Amazon S3 bucket for Enterprise Frontier Safeguards on Claude Platform. Should I write a scheduled job to purge the expired sealed data?*

You don't set up any cleanup. When Enterprise Frontier Safeguards (EFS, in beta) on Claude Platform uses an Amazon S3 bucket as customer-owned storage, Anthropic does the deleting. It removes an object of Sealed Safety Data (prompts, responses, and model reasoning encrypted in Anthropic's format) once everything in that object is past the retention period, which is up to 28 days after the request is sent. The condition applies to the whole object: all of its contents must have expired before Anthropic deletes it. Old versions and some objects stay longer.